**How do I verify Claude's hiring analysis before acting on it?**

*Claude made me a workbook from our hiring export showing which interview criteria predict success. I'm about to drop one interview stage because of it. Anything I should do first?*

Yes, check it against your own data before you change a screening step. The part you're relying on is the signal audit, the workbook tab in which Claude shows which criteria actually predict success. Pick one figure from it, such as the success rate behind your strongest signal, and recount that figure by hand from the raw rows in your export. For example, if the audit says that your technical assessment moves the success rate from 8% to 34%, count the matching candidate rows in the CSV or XLSX and see whether you get the same rate.